**Connector Transport setting**

**Transport** is a setting on a Claude for Government connector that selects how Claude talks to the server. A connector links Claude to an external service running a Model Context Protocol (MCP) server, which publishes tools that Claude can call. The setting has two options, HTTP and SSE, and the administrator chooses the one that matches what the server supports.